Turning a CSV row into JSON, finding a warehouse by its ID, and multiplying quantity by unit price have one thing in common: ordinary code does them directly. An order-handling agent on the Claude API that spends a model call on any of them waits through an extra round trip for no benefit. The latency lever that addresses this is taking steps off the model: format conversions, keyed lookups and arithmetic that the application can do are handled in the application, with no call to Claude.